**Can I just loop on Delete project until it returns 200?**

*My instinct is to retry forever. This is a Claude Enterprise project in the new projects experience, deleted via the Compliance API.*

Branch on the response instead. A 200 means the project is gone. The failures have different causes:

- **403:** organization settings refused the delete.
- **409:** sessions are blocking the delete, and nothing was deleted.
- **Timeout, 429, or 5xx:** treat it as a possible partial delete and follow the retry rules.

For retries, first look for an `x-should-retry: false` header; if it's there, don't repeat the call. Otherwise repeat with backoff after a timeout or 5xx, and wait at least `retry-after` seconds after a 429. A project with many sessions can take several calls, and sessions already deleted stay deleted.